Holders of a `read:analytics` key in a Claude Enterprise organization generally cannot see what members named their own private or personal-plugin skills. The name becomes visible only when the owner used the skill from Claude Code or Cowork within the period requested, and what appears then is the name that client reported at that time. In every other case, a member's own skill comes back from the Claude API's Get Skill Usage endpoint (`GET /v1/organizations/analytics/skills`) with a null `skill_display_name`.